**Which data providers to connect for a memo**

Tomás handles research operations at an asset manager. The analysts want Claude to draft investment memos, and they have asked him which data services to hook up: they need numbers from company filings, and they need a view of each company's rivals.

For Claude's investment memo workflow, two connections cover those needs. Daloopa supplies SEC filings and fundamental data. S&P Global supplies market intelligence and competitor analysis. Both are set up as connectors, which give Claude access to financial data providers and are found in the connector library in Claude's settings. With them in place, Claude pulls data from both, calculates growth rates and margins, and compares performance across competitors.

Tomás should check eligibility first. The workflow uses capabilities available to Claude Enterprise customers, and the connectors may require existing subscriptions or licenses with the providers.